**My code-review agent fetches the diff, then the style guide, then writes its verdict. Could that sequence run inside a Claude API batch?**

Not as a sequence. Every batch request is single-shot, so there is no point partway through where Claude calls a tool, gets the result and continues. What you can sometimes do is flatten the loop: have your own code fetch the diff and the style guide first, put both into one request, and batch that. This works when the inputs can be gathered up front. Treat it as an architecture decision, not a setting you flip, because handing Claude everything at once changes how it reasons about the task. Compare the flattened version against your evaluation before switching.